When the outcome of a patent comparison turns on how a single claim term is read, choosing a meaning amounts to claim construction, which is part of a formal freedom-to-operate opinion by registered patent counsel. A first-pass triage handles the problem by identifying the term and presenting its two plausible constructions, with neither selected. That is the approach of `/ip-legal:fto-triage`, a skill in the ip-legal plugin of Anthropic's claude-for-legal repository, which lists construing claims among the things it does not do.